Ngozi has inherited a live Zoom integration from a teammate who moved to another project. Reading the code, she tries to work out which parts reach out to Zoom and which parts run because Zoom reported something.

The app uses Zoom Rivet, a library whose module clients bundle auth, webhooks and REST wrappers. According to the rivet-sdk skill in the partner-built Zoom plugin (anthropics/knowledge-work-plugins), a running Rivet app does its work in two ways. API calls are made through `client.endpoints.*`, the typed REST wrappers. Event-driven actions run through callback handlers.

That gives Ngozi two things to search for. Uses of `client.endpoints.*` show where the app calls the Zoom APIs. The handlers appear wherever listeners were registered, either with a shortcut such as `onSlashCommand` or with the generic form:

```
webEventConsumer.event("event_name", handler)
```